**A planning conversation before tuning a prompt against an eval**

Two engineers are preparing to hill-climb on an eval for their Claude-powered summarizer. Hill-climbing means making repeated changes and using the eval's pass-rate to decide which ones to keep. Each round costs money.

**Ana:** We have 25 cases, and I can read them all in one sitting. Isn't that enough?

**Ben:** It would be if reading them were the only requirement. We already know we'll iterate on this eval, so its size has to match the improvement we want to see. What gain would make you ship a new prompt?

**Ana:** Ten points or so.

**Ben:** Then put that next to the noise. For a pass-rate, the noise floor is about `1/sqrt(n·reps)`, where n counts cases and reps counts runs per case. We planned two runs each, so 25 × 2 gives roughly ±14 points. A real ten-point gain fits inside that band.

**Ana:** Could we start now and add cases if the results look unclear?

**Ben:** That's the expensive order. We could pay for several rounds and only then learn that the eval was unable to show the win. Cases and repetitions get budgeted together, before round one.

**Ana:** What are the options?

**Ben:** Two routes lead to the same resolution. One is to grow to fifty-plus inputs and keep a random held-out slice. The other is to stay with fewer inputs and repeat each more often. Our 25 cases at eight runs make 200 observations, which the formula puts near ±7 points, under your ten.

**Ana:** Write both numbers in the plan, the floor and the gain we'd act on.